The `/policies` paths of a Zoom Phone shared line group (SLG) carry five operations at two levels. GET and PATCH on the group's policies path read and update its policy. POST, PATCH and DELETE on a path ending in `policyType` add, update and delete a policy setting. The partner-built Zoom plugin in anthropics/knowledge-work-plugins lists:

```
GET    /phone/shared_line_groups/{sharedLineGroupId}/policies    getSharedLineGroupPolicy
PATCH  /phone/shared_line_groups/{sharedLineGroupId}/policies    updateSharedLineGroupPolicy
POST   /phone/shared_line_groups/{slgId}/policies/{policyType}   addSLGPolicySubSetting
PATCH  /phone/shared_line_groups/{slgId}/policies/{policyType}   updateSLGPolicySubSetting
DELETE /phone/shared_line_groups/{slgId}/policies/{policyType}   removeSLGPolicySubSetting
```